**What goes inside `if err != nil` after a Claude call in Go?**

*Right now I just return `err` from `client.Messages.New`. I'd like to react differently by failure kind. What order do the steps go in?*

With the Claude API Go SDK there are four steps: check `err != nil`, declare a `*anthropic.Error` variable, unwrap into it with `errors.As`, then switch on the status.

```go
_, err := client.Messages.New(ctx, params)
if err != nil {
    var apierr *anthropic.Error
    if errors.As(err, &apierr) {
        switch apierr.StatusCode {
        case 404:
            // bad model ID / resource
        case 429:
            // back off and retry
        default:
            // other API error
        }
    } else {
        // transport-level error
    }
}
```

Pass the address, `&apierr`, to `errors.As`. Keep the `default` case for statuses you haven't listed, and keep the `else` for failures that aren't API responses at all.